Eight thousand auction lots need descriptions by Friday, so an antiques house points a pool of Go goroutines at the Claude API. Partway through, calls start failing, and the code discards those lots as if the input were bad. The failures carry status 429, `rate_limit_error`, which usually means too many requests.

In the Claude API Go SDK, a 429 arrives as an `*anthropic.Error`, the type used for every non-2xx response. The fitting reaction is to back off, meaning wait, and then retry the request:

```go
var apierr *anthropic.Error
if errors.As(err, &apierr) && apierr.StatusCode == 429 {
    // back off and retry
}
```

Those lots belong back in the queue after a pause. One exception applies: a 429 can also come from a monthly spend cap, and that kind is not retryable, so an endless retry loop is the wrong design.